Pricing tables and context window figures describe what a model costs and how much it can handle, but safety testing is recorded elsewhere. An engineer weighing `claude-sonnet-5-6` for an agent workload who wants to read about its safety evaluations, along with the decisions about deploying it, should open https://www.anthropic.com/document/claude-opus-5-6-sonnet-5-6-system-card. Anthropic calls that document the system card, and it is listed among the additional resources for Claude Sonnet 5.6.